**Q: I've been polishing the config for my agent-sdk-workshop breakout so the agent gives the best possible answer on the first run. That's the goal, isn't it?**

It isn't. The starting config of a breakout, which is an agent for one use case in Anthropic's agent-sdk-workshop repository, should be intentionally imperfect. Attendees need to be able to improve it themselves, for example by adding a sub-agent or adjusting the prompt.

Imperfect doesn't mean broken, though. The starting `config.py` should work out of the box: it runs and produces plausible output. Aim for okay output with a clear path to good output, and put the improvements you've found into the README's "What to tinker with" part as specific things for attendees to try.